**The `fits` test inside `resized_size` (Python)**

`fits` is the inner check of `resized_size`, Anthropic's Python reference helper that computes the exact size Claude resizes an image to before padding. A candidate size passes three conditions: the width rounded up to a multiple of 28 stays within `max_edge`, the rounded height does too, and the visual token count (one token per 28x28 pixel patch) stays within `max_tokens`. If the original passes, the helper returns it unchanged. Otherwise it binary-searches the long edge for the largest aspect-preserving size that passes. The defaults shown are for the standard resolution tier.

```python
import math

def fits(w, h, max_edge=1568, max_tokens=1568):
    return (
        math.ceil(w / 28) * 28 <= max_edge
        and math.ceil(h / 28) * 28 <= max_edge
        and math.ceil(w / 28) * math.ceil(h / 28) <= max_tokens
    )
```